On Monday morning an estimator, Tomasz, finds a valve-body request flagged as having gone quiet. He assumes the chance to bid has passed and that someone must reopen it before he can act.

Nothing needs reopening. In the intake form contract of Anthropic's claude-for-manufacturing plugin, the form that `customer-inquiry-intake` produces for each RFQ (request for quotation) carries two separate fields. `inquiry_state` tracks the inquiry's own life, and `stale` there means it is waiting on the customer. `bid_decision_state` tracks whether a human has ruled.

```yaml
inquiry_state: stale
bid_decision_state: draft
```

A stale inquiry is still `open` for decision purposes, and its `bid_decision_state` is still `draft`. Tomasz can rule on it as he would on any undecided inquiry, moving it to `confirmed` or `declined`, which only an estimator can do.